A school district's scheduling program has no API, so an agent operates it with mouse and keyboard to enter room changes. It runs on Claude Opus 5 through the Claude API, declaring `computer_20251124` with that tool's beta header. Pointed at Claude Fable 5.2, it gets a 400 error before the first click.

That earlier computer use tool is accepted by Claude Fable 5.2 and Claude Mythos 5.2 on Amazon Bedrock only. Every other platform, the Claude API included, returns the 400 error for it.

The agent needs the computer use toolset: declare `computer_toolset_20260801` in place of `computer_20251124`. Renaming is only part of the work, because the agent loop, the code that carries out the model's actions, has to be updated for the toolset too. A deployment on Amazon Bedrock could keep the earlier tool.